Renée has installed the `mcp-server-dev` plugin, a reference set of agent skills for building Model Context Protocol (MCP) servers. She wants to expose her museum's collection catalog to an AI assistant, but she sees three skills in the plugin and can't tell which to begin with. She has not yet decided whether she needs visual widgets or a local install.

She should begin with `build-mcp-server`, the plugin's entry point. This skill questions her about the use case, chooses a deployment model and a tool-design pattern, and then routes to a specialized skill if her project calls for one. The specialized skills are `build-mcp-app`, for interactive widgets shown in chat, and `build-mcpb`, for packaging a local stdio server with its runtime. Renée doesn't have to settle those choices beforehand, since `build-mcp-server` picks the deployment model from her answers.